A 100 ms pause after each Zoom API call is the example spacing for avoiding a burst of requests:

```javascript
for (const user of users) {
  await updateUser(user);
  await sleep(100);  // 100ms between requests
}
```

The alternative, sending every update together through `Promise.all`, may run into Zoom's rate limit. Both the warning and the paced loop come from the rate-limits reference of the Zoom plugin in Anthropic's knowledge-work-plugins repository, under the practice of distributing requests over time.